**The Amazon Bedrock entry for `browser_toolset_20260801`**

`browser_toolset_20260801`, the browser use tool that lets Claude operate webpages in your own browser, is available through the Messages API on Amazon Bedrock with Claude Fable 5.1, Fable 5, Mythos 5.1, Mythos 5, Opus 5.5, Opus 5, Opus 4.8, Sonnet 5.5, Sonnet 5 and Haiku 5.5. Four models that support it on the Claude API are left out: Claude Fable 5.2, Mythos 5.2, Opus 5.6 and Sonnet 5.6. Amazon Bedrock (bedrock-runtime) is a distinct listing with its own models.